**Q: I logged in to the proxy VM as myself, ran `claude self-hosted-agent-proxy doctor`, and got failures. Is the self-hosted Agent Proxy broken?**

Not necessarily. Run from your own login, this Claude Code command reports failures that are expected there. Run it as the proxy's account instead, using the full path of that account's `claude`.

If the unit (the proxy's systemd service file) on the VM sets `SELF_HOSTED_AGENT_PROXY_KEY_FILE`, pass the same path with `--key-file <path>`. For example, with an account named `agent-proxy`:

```bash
sudo -u agent-proxy -H /var/lib/agent-proxy/.local/bin/claude self-hosted-agent-proxy doctor --key-file /etc/agent-proxy/agent-proxy-key
```